**Q: Minimal Python example of Claude streaming plus web search? I just want the text printed as it arrives.**

With the Anthropic Python SDK, create a client, open `client.messages.stream(...)` as a context manager with the web search tool listed, and loop over `stream.text_stream`:

```python
client = anthropic.Anthropic()

with client.messages.stream(
    model="claude-opus-5-6",
    max_tokens=1024,
    tools=[{"type": "web_search_20250305", "name": "web_search", "max_uses": 5}],
    messages=[
        {"role": "user", "content": "What is the weather like in New York City today?"}
    ],
) as stream:
    for text in stream.text_stream:
        print(text, end="", flush=True)
```

This request asks `claude-opus-5-6` for current weather information and makes web search available to it. Each piece of text is printed with `end=""` so that the fragments join without added line breaks, and `flush=True` pushes each one to the terminal immediately.